# Comparing four tool families in the ChartMogul plugin

The Claude marketplace lists ChartMogul as a plugin for analyzing subscribers, recurring revenue and churn. By the listing's account, ChartMogul's MCP (Model Context Protocol) server gives AI assistants secure access to a company's subscription analytics and customer data. Part of its tool list sorts, by name, into four families.

| Family | Tools |
|---|---|
| Revenue metrics | `ARPA`, `ASP`, `CMRR`, `CMRR_movements`, `LTV`, `MRR_and_ARR`, `MRR_movements` |
| Benchmarking | `benchmarks`, `benchmarks_metadata`, `benchmarks_segmented`, `account_retention_for_benchmarks` |
| Cash flow | `cash_flow`, `cash_flow_analytics`, `cash_flow_summary` |
| Currency | `currency_fluctuation`, `currency_fluctuation_summary` |

The revenue-metric family is the largest of the four, with seven tools, and it is the only one whose names use capitalized metric abbreviations. Two of them end in `_movements`: `CMRR_movements` sits beside `CMRR`, and `MRR_movements` sits beside the combined `MRR_and_ARR` tool.

Benchmarking comes next with four tools. Three begin with `benchmarks`, either alone or followed by `_metadata` or `_segmented`, while `account_retention_for_benchmarks` puts the word at the end.

Cash flow and currency follow a similar pattern to each other. Each has a base tool, `cash_flow` or `currency_fluctuation`, and a partner ending in `_summary`. Cash flow has one more member, `cash_flow_analytics`, which has no counterpart among the currency tools.

The marketplace listing supplies these names without per-tool descriptions or parameters, so the comparison here covers naming and grouping rather than the data each tool returns.